**Reading `thread_not_found` from the error body**

`thread_not_found` signals that the Claude Messages API could not continue a message thread (beta), its briefly stored conversation. The continue request, which sends only new messages, returns HTTP 404, and the code sits at this path:

```
error.details.error_code: "thread_not_found"
```

The error does not explain the cause. Inspect `error_code` before replaying, which means resending the full conversation in a new create request. A request naming an unknown model gets a 404 too, and that failure is not a thread error.